One developer wants only a link about Claude API latency, a second has an idea to test, and a third would like a search for improvements to run while nobody is watching. Others bring a lone question or ask for their options to be listed. None of them has to go through a full optimization exercise, and the work is shaped around the testing and measurement habits their projects already have. All of these requests fall within the intended scope of the claude-api skill's `/claude-api latency-optimize` workflow.